After prototyping in Python, a pottery-supply shop is rebuilding its glaze-advice chat in PHP. The developer expects a family of exception types for failures that occur while Claude's reply is streaming and asks which ones to list.

Only one is needed. When a Claude API stream has started, the API reports a failure as an error event in the stream, and each SDK delivers all such events as a single type, no matter the cause:

| SDK | Type for an error event |
|---|---|
| PHP | `APIStatusException` |
| Java | `SseException` |
| C# | `AnthropicSseException` |
| TypeScript | `APIError` |
| Go | `*anthropic.Error` |
| Rust | `StreamError::Event` |

The shop's PHP code catches `APIStatusException`, the counterpart of Python's `APIStatusError`. Because the status on that error is 200 or missing, the handler looks at `error.type`, such as `overloaded_error`, to decide what to do. A connection that drops mid-stream is a separate case and produces no error event.